**Q: I usually put a "When to use" heading in the body of my SKILL.md and keep the description to a few words. That's the right structure, isn't it?**

Not according to the `skill-creator` skill in anthropics/claude-plugins-official. It calls the `description` field a skill's primary triggering mechanism, meaning the main thing that determines when the skill gets used. The field should therefore include both what the skill does and specific contexts for when to use it. The instruction is explicit: "All "when to use" info goes here, not in the body."

Skill-creator's own description follows this pattern. It opens with "Create new skills, modify and improve existing skills, and measure skill performance." and continues with a "Use when users want to..." sentence listing the situations.